**An inactive user profile in an authorization request**

Passing a `user_profile_id` that isn't an active user profile in your own organization makes the request invalid in Claude Platform OAuth, which is in beta. Forgetting the PKCE challenge or the `state` value has the same effect. The PAR (pushed authorization request) endpoint and the token endpoint usually explain a refusal in a JSON body holding `error` and `error_description`, and for any missing or invalid required parameter the `error` field reads `invalid_request`.